Blocking a prompt in Claude Desktop on 3P ends the turn and tells the user why, and the hook that does this is `UserPromptSubmit`. It can't keep the opening message of a session away from the inference provider. To name the session, the app sends that message in its own title-generation request, which carries no tools and bypasses hooks. Administrators should expect the provider to receive a first message even when it was blocked.